**Is there an Anthropic session on Claude Code aimed at banks and insurers, and who is it for?**

Yes. Claude.com hosts an on-demand webinar titled "Claude Code for Financial Services: Learn from Boris Cherny, Head of Claude Code." Its page describes it as a hands-on session built for FSI engineering teams, where FSI refers to financial services. The stated target audience is "Technical teams looking to deepen their Claude Code deployments," so the session is aimed at technical staff, and the wording points to teams that want to take an existing use of Claude Code further. The page labels the webinar "On demand."